Whenever its deploy function throws, an esports tournament site's release helper logs the problem and moves on. The conversation then hangs with no final answer.

Logging isn't enough in Claude Managed Agents (beta, header `managed-agents-2026-04-01`), because a call to a custom tool (one the client's code runs) stays open until it has a result. A failure gets a result too. In Python, the client catches the exception and reports it with `is_error` true:

```python
try:
    text, is_error = run_deploy(tool_input), False
except Exception as error:
    text, is_error = f"Deploy failed: {error}", True
client.beta.sessions.events.send(
    session_id,
    events=[{
        "type": "user.custom_tool_result",
        "custom_tool_use_id": call_id,
        "content": [{"type": "text", "text": text}],
        "is_error": is_error,
    }],
)
```

If `run_deploy` raises `ValueError("branch is required")` because the input lacks a branch, the agent receives the text `Deploy failed: branch is required`. The same send call covers success and failure.